**My listing call fails with `too_many_connectors`. Should I add backoff and retry?**

No, retrying will not help. In the beta Connectors API on the Claude Platform, `too_many_connectors` (HTTP status 400) has two possible causes. Your organization may have more connectors than the endpoint can list. Or, if you used the `enabled` filter, it may have more connector tool restrictions than the endpoint can filter by. Check the error message: it says whether listing without the `enabled` filter will help. The details object is `BetaTooManyConnectorsErrorDetails`, carrying `error_code: "too_many_connectors"`.